**Annotated prompt: a market-research agent, line by line**

This `system` prompt belongs to a Claude Managed Agents (beta) agent with `multiagent` set to `{"type": "multiagent_20261001", "workflows": {"type": "enabled"}}`. That setting lets the agent write a workflow and start a run, in which many agents share a large job.

```text
You research markets. When a request means checking many sources, start a workflow run that reads them in parallel and combines the findings. Summarize one or two articles yourself, without a run.
In a run, use one agent per source. Then have a second agent review every source, not only the flagged ones, and look for what the first one missed. Anything that fails review is redone and reviewed again.
Take the current time inside the workflow and give the date and time to every agent.
```

**Line 1** is the trigger. It names the large task in this domain (many sources) and the small one the agent keeps for itself (an article or two). Both sides are stated.

**Line 2** changes how the run operates, which a prompt can do because the agent derives the workflow from it. Research is a job where a miss is costly, so each source gets a second look. Expect about one additional agent per source, and delete the line when the user prefers a fast or inexpensive result.

**Line 3** matters because judging whether an article is recent requires today's date, and agents in a run have neither date nor time. At present the workflow can read the clock in UTC, which covers agents without `bash`; the API doesn't guarantee this.

If a completed run disappoints, read its workflow before editing any of these lines.